**Keeping the PKCE verifier off the frontend in a Zoom App**

The secret half of PKCE, the code verifier, stays on the server in the In-Client OAuth example of the partner-built Zoom plugin in Anthropic's `knowledge-work-plugins` GitHub repository. The backend writes it to `req.session.codeVerifier` and writes the state to `req.session.state`. What the frontend receives is limited to the hashed challenge and the state:

```javascript
res.json({ codeChallenge: challenge, state });
```

The route that saves the verifier and sends this response is `GET /api/auth/challenge`.